`max` effort on Claude Fable 5.2 and Claude Mythos 5.2 has a narrow role. At this level of the effort parameter, which governs token spending, the model optimizes for capability without regard to token cost. Compared with `xhigh`, it runs slower and costs more, and the improvement is often small. Keep it for two situations: measuring the model's ceiling, and the rare task where neither time nor tokens matter.